Claude API access tokens behave like API keys inside a `limited` cloud sandbox in Claude Managed Agents (beta): they fail in the same cases. Other kinds of Claude credentials that belong to an organization other than the session's also fail, on every call listed as restricted for these sandboxes. The outcome of a restricted call therefore depends on the kind of credential that the sandbox code presents.